Two events produce an alert email from a self-hosted Claude Managed Agents server: an agent being paused, and new high-risk sessions turning up in the daily check. The feature behind both messages is risk detection. It delivers them over an SMTP server that you supply and connect in the server's settings, which is why mail configuration comes before the feature is enabled.